**I'm fairly new to Solana development and came across the Helius plugin for Claude. What does it actually give me once it's installed?**

The Claude marketplace listing for the Helius plugin names three things, all aimed at building on the Solana blockchain. The first is live blockchain tools, the second is expert coding patterns, and the third is autonomous account signup. In full, the description reads: "Build on Solana with Helius — live blockchain tools, expert coding patterns, and autonomous account signup". Those three items are the listing's own summary of the plugin, so "expert" and "autonomous" are its wording. The description is a single line and does not name the individual tools or patterns, nor does it explain how the signup works.